The `client-comms/` README in the Claude for Law School Clinics plugin (`legal-clinic`, in Anthropic's anthropics/claude-for-legal repository) gives four reasons for keeping a per-case log of client contacts. The first is malpractice defense, because a claim that "we communicated X on date Y" needs a record. The second is continuity at handoff, and the third is pattern visibility. The fourth is client file retention: the README says law school clinics have retention obligations and that the log is part of the complete file.